**Q: `ending_date` on the skills analytics endpoint: inclusive? Any limits? What if I omit it?**

On the Claude API's `GET /v1/organizations/analytics/skills` (Claude Enterprise plan, `read:analytics` scope), `ending_date` is exclusive. It is a UTC date in YYYY-MM-DD format and is valid only together with `starting_date`. This request covers February 1 through February 7:

```http
GET /v1/organizations/analytics/skills?starting_date=2026-02-01&ending_date=2026-02-08
```

It has two upper bounds: it can be at most today, and at most 366 days after `starting_date`. If you omit it, it defaults to today. That default is resolved once, when the first page is served, and reused for the rest of the pagination sequence, so the range doesn't move if the UTC date changes while you page through results.